A podcast company keeps episode transcripts as raw strings and wants listeners' questions answered with the supporting sentence attached. Before wiring in real episodes, an engineer wants a tiny two-sentence test.

The Claude API C# SDK handles this with a citable plain text document. A `DocumentBlockParam` wraps the string in a `PlainTextSource`, gives it a `Title`, and enables citations, which are pointers from the answer back to the supplied text. The document shares the user message's list with a `TextBlockParam` question:

```csharp
new UserMessageParam
{
    Content = new List<ContentBlockParam>
    {
        new DocumentBlockParam
        {
            Source = new PlainTextSource("The grass is green. The sky is blue."),
            Title = "My Document",
            Citations = new CitationsConfigParam { Enabled = true },
        },
        new TextBlockParam { Text = "What color is the sky?" },
    },
},
```

For production, the transcript string and episode name replace the test values. `Content` must stay an explicit `List<ContentBlockParam>`, because a bare `[...]` there is error CS9174.